Ask what a Claude Sonnet 5 request needs most. If the answer is fast turnaround for chat or other non-coding traffic at high volume, choose `low`. If it is quality on complex reasoning, coding or agentic work, with speed and cost secondary, choose `high`. The hardest coding and agentic jobs call for `xhigh`, and a task that must have the highest capability regardless of tokens consumed calls for `max`. All four are values of the effort parameter, the token-spending control that the Messages API takes as `output_config.effort`.